**Where should a mode notice sit in the conversation?**

Directly behind the newest user message. That position has two benefits on the Claude API: every cached byte ahead of the notice stays as it was, and the rule that a system message must follow a user turn is satisfied. Anthropic's orchestration mode example, written with the Python SDK for `claude-opus-5-6`, toggles its parallel-subagent mode this way. The feature is called mid-conversation system messages, and it depends on model and platform support. A turn that enters the mode, where `MODE_ENTER` holds the full mode text, adds these two items:

```python
messages.append({"role": "user", "content": user_input})
messages.append({"role": "system", "content": MODE_ENTER})
```